Noor, a junior developer at a property agency, has reached the point where Claude replies to her Python script by asking to look up a listing. The lookup lives on a Model Context Protocol (MCP) server, and she is about to write her own request code and her own checks on the returned data.

The MCP Python SDK (2.4.0 or higher) already provides both. Claude's request arrives from the Messages API as a `tool_use` block with a `name` and an `input`. Noor passes these to `call_tool` on her connected `Client`, which runs the tool and validates the result against the declared schema.

```python
for tool_use in (content for content in response.content if content.type == "tool_use"):
    result = await self.client.call_tool(tool_use.name, tool_use.input)
```

She then converts `result` into Messages API content blocks and returns it to Claude in a `tool_result`.